Explaining, comparing and charting the results of a query against Rystad Energy's data cubes can all take place inside a Claude conversation. The cubes are Rystad's proprietary datasets, with UCube and PowerCube among them, and the figures that a query returns become material that Claude can work with in these three ways. This capability comes from the plugin named Rystad Energy - Ask Data.